An answer to an employee's policy question is meant to pair a plain explanation with the policy's own wording, mention exceptions and special cases, and end with a contact for edge cases. Claude is told to begin by searching the knowledge base for the relevant document, then explain, quote, note exceptions and name the contact. Those five steps are laid out under "How to Answer" in policy-lookup, a skill of Anthropic's human-resources plugin.